**New analytics API means a new history window and renamed metric columns in our warehouse, I presume?**

No. For a Claude Enterprise organization coming from the legacy usage and cost reports, these stay the same in the Usage and Cost Analytics API (beta):

- the earliest date you can query
- the 456-day lookback
- the 31-day maximum span per request
- the metric fields and the amount fields
- the `actor` fields for a user
- the `data_refreshed_at` timestamp

Your backfill windows and column names can therefore stay as they are. The position of the fields does change: on `/analytics/usage` and `/analytics/cost`, dimensions are nested in `group` and metrics in `usage` or `cost`. Requests with `1m` buckets also have a tighter limit of 24 hours.